**Message Batches created with `2026-10-21`**

A Message Batch created with Claude API version `2026-10-21` has each of its requests held to that version's Messages API breaking changes. Those changes refuse sampling parameters, `document` blocks placed directly in `assistant` messages, and non-empty `citations` on `text` blocks in `user` messages. They apply to `POST /v1/messages` and to token counting in the same way, so batch and counting code belongs in the migration too.